What happens when someone who supports executives takes a vacation and their laptop isn't open? Cyera's Joe Tustin raised that question because those employees' agents turn out a lot of work. He used it to show that more teamwork calls for different functionality, a team agent being one example. For the individual case, Cyera VP of AI Steve Klementowski's view was that the role of personal agent is one Claude Cowork fills very well.